Claude Cowork sits at the human operator end of the agentic identity spectrum in Jason Clinton's CISO's guide to agentic AI. That spectrum runs from system service accounts with no human identity attached to agents using a human credential. With Cowork, an employee at a keyboard is accountable for the outcome, and the agent acts on their behalf in systems they authorized, increasingly running in the cloud. Clinton, Anthropic's Deputy CISO, calls the threat model straightforward, because the agent is essentially Claude Code running either locally or inside a hosted interface.